A price-comparison agent is set up to read a retailer's product links. The retailer's host is on the agent's own approved list, but some links fail anyway, notably short ones that bounce to a different site.

Two lists can be in force in Claude Managed Agents. Besides the tool's own `allowed_domains` or `blocked_domains` in `agent_toolset_20260401`, an organization may have domain restrictions set on the Claude Console's Capabilities page. With those set, `web_search` returns only results that both the organization's list and the tool's list allow. `web_fetch` returns an error result for a URL that either list excludes, and the same check covers any URL a redirect leads to. For the failing links, the developer should find the destination host after the redirect and confirm that both lists permit it, along with the starting host.